The TheySaid plugin for Claude, which runs AI usability tests from the chat, does not require an existing TheySaid account. Its OAuth flow, the authorization step for the plugin, handles two things inline: signing up and creating a workspace. The Claude marketplace listing states this directly with the words "No existing account needed".